**Q: Plain chat works on our Claude Opus 5.5 deployment in Microsoft Foundry, but adding code execution returns a 400. Should I file a bug?**

Check the hosting option first. If the deployment is Hosted on Azure, `400 Bad Request` is the designed response, because code execution isn't supported there. The same status comes back for requests that use Agent Skills, programmatic tool calling, the Files API, or web search and web fetch tool versions later than `web_search_20250305` and `web_fetch_20250910`.

All of these are available on Foundry deployments hosted on Anthropic. Claude Opus 5.5 comes in both hosting options, so you can create a second deployment with the Hosted on Anthropic version and send its deployment name in the `model` parameter.